**Combinations are the first thing a short budget loses**

Testing sets of changes switched on together comes last when money for Claude API latency experiments is short. Just ahead of it sit individual changes measured on the eval, taken by expected saving. Earlier still are the model, effort and thinking configurations: a quick first pass, then a first full pass for those remaining, then their later passes. At the very front are measurements from single requests, logs and counts, led by caching. A measured latency search follows this order after holding back its final re-run, stopping when funds end.